`Remote Control got an unexpected server response` in Claude Code is fixed by updating Claude Code and then reconnecting Remote Control, the feature that opens a local session to claude.ai/code and the Claude mobile app. Exit Claude Code first. In your shell, update it and resume the conversation:

```bash
claude update
claude --continue
```

Once the conversation is open again, reconnect from the Claude Code prompt:

```text
/remote-control
```